**Q: Suppose removing the supplier's name makes D4 of our 8D impossible to follow. I believe the Claude for Manufacturing root-cause-capa skill hands that decision back to the quality owner rather than settling it itself. Have I got that right?**

You have. The skill says the redaction pass must not redact an 8D (the corrective-action report) into incoherence. If taking out the supplier's identity leaves section D4 unreadable, Claude says so in the redaction diff, the side-by-side record of changes, and the quality owner decides. The right answer varies. Sometimes the customer is told that a material supplier is implicated without being told which one, and sometimes the contract requires the name. That call belongs to the quality owner, not the skill.